Whether a Zoom Virtual Agent Android sample is written in Java or in Kotlin, the bridge contract it follows is the same, meaning that both versions share one set of conventions for communication between JavaScript and native code. This is an observed sample pattern, and it is recorded in the Android reference map, `android-reference-map.md`. That file belongs to the virtual-agent skill of the partner-built Zoom plugin, which is kept in Anthropic's knowledge-work-plugins repository.